**Q: My custom instructions in Claude have grown huge because I put my whole data analysis procedure in them. I only need it occasionally. Is there a better place for it?**

Move that procedure into a skill. Custom instructions apply broadly to all of your conversations with Claude, including the ones that have nothing to do with data analysis. A skill is a folder of instructions, scripts, and resources that is task-specific and loads only when relevant, which makes skills the better choice for specialized workflows like yours.

Keep in custom instructions whatever should hold across every conversation, and put the analysis steps in a skill. Skills require code execution to be enabled.